**The case where piping into `ant` is the right choice**

Pipes are normally discouraged with Anthropic's `ant` CLI, which can miss a body that arrives late. A secret in a required field reverses the advice. The usual alternative, a here-string, can leave the body in a temp file, while a missed pipe is harmless in this case: `ant` stops without sending anything. Creating a vault credential, where `auth` carries the secret on `beta:vaults:credentials create` (beta), is an example. The form to use is:

```sh
printf '%s' "$body" | ant ...
```